**Our long-running Agent SDK sessions leave huge transcript files. Can Claude Code trim them without breaking resume?**

Set `CLAUDE_CODE_TRANSCRIPT_LOCAL_GC` to `1`, available in Claude Code v2.1.287 or later for long `-p` and Agent SDK sessions. Following each compaction, if the transcript file has passed 5 MB, Claude Code deletes the history that precedes that compaction. From v2.1.296, it skips the trim when the file would shrink by under 10%. Resume is unaffected: you get the same conversation back, trimmed file or not.

The variable must be present in the environment you start Claude Code from. An `env` block in a settings file can't enable it.

```bash
export CLAUDE_CODE_TRANSCRIPT_LOCAL_GC=1
```